A choir director uses a small app that answers questions about the festival handbook, a PDF with real text in it. One answer is labeled "pages 3–4," yet she finds the whole quoted sentence on page 3 and nothing related on page 4. She reports it to the volunteer who built the app.

The label misreads the citation. When citations are enabled for a PDF in the Claude API, each one gives its location in `start_page_number` and `end_page_number`. Pages count from 1, and `end_page_number` is one past the end. A quote that sits only on page 3 therefore has an `end_page_number` of 4. The volunteer should subtract one for display, as in this Python line:

```python
last_page = citation["end_page_number"] - 1
```

The label then reads "page 3." Plain-text documents use character positions instead, and those begin at 0.